To estimate what a resumed turn will cost, count every request the API served for it: the first one, each resuming request, and any retry. Then apply the rates of the model involved, as listed in model pricing, or consult cloud platform pricing if the calls go through a cloud platform. This per-request accounting, with retries included, is how the beta Resumable Messages feature of the Claude API is billed.